**Code review: a link-status check for Claude Platform OAuth linked billing (beta)**

The change under review adds a shell step that asks whether a customer's user profile is linked to the team's OAuth app. It also exports `ANTHROPIC_AUTH_TOKEN` for the whole environment, where Anthropic SDK code runs too, and it drops billing error handling for customers reported as `connected`.

```bash
curl "https://api.anthropic.com/v1/user_profiles/uprof_01HV9Z" \
  -H "authorization: Bearer $ANTHROPIC_AUTH_TOKEN" \
  -H "anthropic-version: 2026-10-21"
```

**Comment 1: two pieces are missing.** The check needs the app's client ID in `oauth_app_id` and the `user-profiles-search-2026-08-30` beta header, sent as the operator service account. Corrected:

```bash
curl "https://api.anthropic.com/v1/user_profiles/uprof_01HV9Z?oauth_app_id=clid_01ABcDeFgHiJkLmNoPqRsTuV" \
  -H "authorization: Bearer $ANTHROPIC_AUTH_TOKEN" \
  -H "anthropic-version: 2026-10-21" \
  -H "anthropic-beta: user-profiles-search-2026-08-30"
```

**Comment 2: keep the direct HTTP call.** Another reviewer proposed moving this step to the SDK. The SDK doesn't send `oauth_app_id`, so cURL stays.

**Comment 3: narrow the variable.** `ANTHROPIC_AUTH_TOKEN` holds the service account's access token. If the SDK or CLI can see it, they use it in place of Workload Identity Federation. Set it only where cURL runs.

**Comment 4: restore the error handling.** A `connection_status.type` of `connected` reports an active connection to the app. It gives no promise that a request bills the customer. Each request that bills a customer has to handle the `403` codes and the two `402` billing errors.

**Comment 5: check `truncated`.** If later code walks `oauth_connections.data`, it should expect up to 100 of the profile's connections to the app, and treat the list as possibly incomplete when `truncated` is set.